**Troubleshooting: a key does nothing in the Claude Code transcript viewer**

*Symptom.* You open the transcript viewer in Claude Code with `Ctrl+O`, press one of its shortcuts, and nothing happens.

*Likely cause.* Claude Code has two renderers, the classic renderer and fullscreen rendering, and most viewer shortcuts are available in only one of them.

*Diagnosis.* Run `/tui` with no argument to see which renderer is active, then compare the result with this table.

| Key | Action in the viewer | Renderer |
| :- | :- | :- |
| `?` | Toggles the keyboard shortcut help panel | Fullscreen |
| `{` / `}` | Jumps to the previous or next user prompt, like vim paragraph motion | Fullscreen |
| `[` | Writes the full conversation to the terminal's native scrollback | Fullscreen |
| `v` | Writes the conversation to a temporary file and opens it in `$VISUAL` or `$EDITOR` | Fullscreen |
| `Ctrl+E` | Toggles showing all content | Classic only |

*Related problem: you want to search the conversation with terminal tools.* In fullscreen rendering, press `[` in the viewer. With the conversation in native scrollback, `Cmd+F`, tmux copy mode and other native tools can search it.

*Related problem: `Ctrl+E` doesn't expand content.* The show-all toggle isn't available in fullscreen rendering. Its key can be rebound through the `transcript:toggleShowAll` action.

*Leaving the viewer.* Press `q`, `Ctrl+C` or `Esc`. All three can be rebound through the `transcript:exit` action.